An HTTP 410 while paging through the legacy Claude Enterprise cost report is what an expired cursor returns, which can happen once the underlying data has refreshed. The remedy is to begin again at the first page. In normal operation, each follow-up request repeats the original parameters and adds `page`, set to the cursor from the prior response. That cursor is `next_page`, which turns null once `has_more` is false. Both fields come from `GET /v1/organizations/analytics/cost_report` (Claude Enterprise plan, `read:analytics` API key).